A real estate agent's assistant built a listings gallery that appears in the chat. The addresses and prices show, but every house photo is a broken icon. The pictures are linked from the agency's image host.

External `<img src>` images break in an MCP app widget, the interface that an MCP tool renders in a sandboxed iframe. The `apps-sdk-messages.md` reference of the `build-mcp-app` skill, in the mcp-server-dev plugin of anthropics/claude-plugins-official, names two causes: the Content-Security-Policy's `img-src` rule and referrer hotlink blocking. Its fix moves the download to the server. The MCP server fetches each image server-side and inlines it as a `data:` URL in the tool result payload. The widget receives that payload through `app.ontoolresult`, its primary data-in path, and can use the `data:` URL without requesting anything from the image host.